**Changing status for one user or several in Zoom Contact Center**

When several Zoom Contact Center users need their statuses changed together, the request goes to a status path that names no individual user:

```
PATCH /contact_center/users/status
```

Zoom's API gives this batch update the operation ID `Batchupdateuserstatus`. If only one person's status has to change, the user's ID goes into the path instead, giving PATCH `/contact_center/users/{userId}/status`, summarized as "Update a user's status".